**Okay, I keep getting tangled up on the order of things. For an MCP server that needs a login, which raw HTTP request comes first in Claude Managed Agents, and what goes in each one?**

The agent comes first and the session second, both sent with `anthropic-beta: managed-agents-2026-04-01`.

1. Call `POST /v1/agents`. Declare the server in `mcp_servers` and add an `mcp_toolset` entry to `tools` whose `mcp_server_name` matches the server's `name`. No auth goes in this request.
2. Call `POST /v1/sessions`. Reference the agent you created, as in `"agent": "agent_abc123"`, and attach a vault with `"vault_ids": ["vlt_abc123"]`.

The vault is the store that contains credentials for that MCP server's URL. A session needs an agent that already exists, so always create the agent first.